Duvo's agent system, built on Claude for procurement and supply chain operations, requires human approval for high-risk actions. When a human responds, the agent persists that decision for future runs. Anthropic's case study describes the effect over time: the system accumulates the operational judgment that used to exist only in people's heads.